**Which type do I annotate a base64 PDF block with for beta Claude API calls? I'm on `anthropic` Python SDK 1.x, and the snippet I copied imports `BetaBase64PDFBlockParam`, which fails.**

Annotate it with `anthropic.types.beta.BetaRequestDocumentBlockParam`. Your snippet was written for 0.x, and 1.x removed the name `anthropic.types.beta.BetaBase64PDFBlockParam`.

```python
# 0.x
from anthropic.types.beta import BetaBase64PDFBlockParam

# 1.x
from anthropic.types.beta import BetaRequestDocumentBlockParam
```

The two types are identical, so this is a pure rename and the blocks that you build keep their contents. Change the import and then every other reference to the old name, including annotations further down the file. With 1.x installed, running `pyright` or `mypy` is a good cross-check for references that you missed.